**Two questions to answer before running a risky Claude tool call**

"Has this step been cleared?" and "What values should it run with?" both need answers before a refund, deploy or payment executes. Neither answer should come from Claude's call. In an agent built on Claude Platform's async tools, where Claude keeps working while a call is pending, the application answers both from its own records: it refuses the call while no passed approval or check is recorded, and it looks up the step's values there as well.